**Lead-triage output: what's in each entry?**

Going by the happy-path example of the lead-triage skill in Anthropic's Small Business plugin, an entry has four parts. First come the contact's name, company and numeric score. Next is the last activity, with how many days ago it happened and its type, such as email reply, site visit or email open. Then there is a short context note, for instance on lead age or fit with the owner's ideal customer profile (ICP), and finally a recommended next step. One sample entry reads:

```
3. Priya Nair · BuildFast · Score: 51
   Last activity: 9 days ago (email open)
   Opened the intro email, no reply. 18 days old — approaching stale. One
   more value-add touch (ROI one-pager) before deprioritizing.
```